**Q: I put `pattern: rm -rf /tmp` in a hookify rule. That should flag recursive deletes in general, shouldn't it?**

No. The writing-hookify-rules skill of the hookify plugin (anthropics/claude-plugins-official) uses that very line as its example of a pattern that is too specific, one of the common pitfalls in rule writing:

```yaml
pattern: rm -rf /tmp  # Only matches exact path
```

Because the path is part of the regex, an `rm -rf` aimed at a different directory does not trigger the rule. The skill recommends leaving the path out:

```yaml
pattern: rm\s+-rf
```

The `\s+` part means one or more whitespace characters, so this version matches both "rm -rf" and "rm  -rf" with extra spaces.